A podcast show-notes generator has a loop that resends a retry whenever the discount fails to apply. Some jobs repeat again and again with no change in the result, and the developer needs stop conditions.

Her retries redeem fallback credit tokens, which the Claude API issues on refusals under the `fallback-credit-2026-07-01` beta. The `reason` in `usage.fallback_credit` marks three cases where the loop should end.

`expired` means that the token's 5 minutes are over, or that a single-use token, the kind issued for a message thread, can't be used. Redemption is no longer possible.

`reprice_unavailable` and `not_enabled` mean the request was served without a credit, and there is nothing to change. Both can appear in either redemption mode, `strict` or `best_effort`, so a served response in `strict` mode still needs this check. She should keep the served answer and exit the loop.